The same reply builder serves every tool in a concert ticketing assistant. It sends the tool's data followed by a short reminder, "Mention the resale policy." That works for the seat-map tool, yet the identical pattern is invalid for the sales tool that Claude loops over in code.

The Claude API treats the two cases differently. For regular client-side tool calls, text content may follow the tool results. The sales tool runs through programmatic tool calling, in which Claude's script in a code execution container (`code_execution_20260120` or later) makes the call. While such calls are pending, the response message must hold `tool_result` blocks only, with no text at all, even after the results.

The builder can tell the cases apart by the `caller` field on the `tool_use` block, and drop the reminder when it sees this:

```json
"caller": {
  "type": "code_execution_20260120",
  "tool_id": "srvtoolu_xyz789"
}
```